# How to replace retired configuration keys in Claude Desktop

Claude Desktop v2.37337.1 (2026-10-13) turned five former managed configuration key names into unrecognized keys. Their settings stopped applying, and the deprecation notice no longer appeared to flag them.

**Step 1. Search** your MDM (device management) plist or registry profile, local file and bootstrap configuration for the old names.

**Step 2. Rename** each one. The last column shows what the release did until the new key was set.

| Former key | Replacement | Behavior until replaced |
| - | - | - |
| `isDxtEnabled` | `isDesktopExtensionEnabled` | Extensions were off on third-party deployments and allowed on standard deployments. |
| `isDxtSignatureRequired` | `isDesktopExtensionSignatureRequired` | Unsigned extensions loaded. |
| `enduserAttribution` | `endUserAttribution` | End-user attribution was on. |
| `trustBootstrapLocalExec` | `trustBootstrapDelivery` | A `bootstrapUrl` set by device management (on Windows, machine policy only) was trusted without asking each user. Any other `bootstrapUrl` asked each user. |
| `inferenceGatewayHeaders` | `inferenceCustomHeaders` | No custom inference headers were sent. |

**Step 3. Allow for the registry exception.** Names in the Windows registry ignore case, so `enduserAttribution` stored there still read as `endUserAttribution`. The two spellings differ only in one capital letter.

**Step 4. Fix old value spellings too.** Claude Desktop stopped accepting these on October 7, 2026:

- header maps written as a string or list
- `inferenceGatewayAuthScheme: "auto"`
- `ask-session`
- the older `managedMcpServers` entry forms
- the `orgPluginSettings` record form

v2.37337.1 removed the deprecation notices for these spellings and reported such a value like any other invalid value. When reviewing errors, look for ordinary invalid-value reports and not for a deprecation message.